A side-by-side test of the latest Claude models that leaves effort unset does not compare them at the same level. Three of them, Claude Haiku 5.5, Claude Sonnet 5.6 and Claude Opus 5.6, would run at `medium` on the Claude API, while the fourth would run at `high`. That fourth model is Claude Fable 5.2. To line the models up, or to move one off its default, the developer sets the effort parameter explicitly in each request.